Anthropic's "Refusal responses" reference answers three questions about a refusal on Claude Platform, where a refusal means that a Claude model declined a request. It lists the fields that a refusal has. It says when the refusal arrives. It also describes how a refusal shows in four settings: batches, threads, compaction, and Managed Agents.